**A first Python call to Claude with the `openai` package**

Before wiring anything into her gardening-advice newsletter tool, a Python developer wants the smallest possible proof that her installed OpenAI SDK can reach Claude. Anthropic's OpenAI SDK compatibility layer, intended mainly for testing and comparing models, needs only a short script:

```python
import os

from openai import OpenAI

client = OpenAI(
    api_key=os.environ.get("ANTHROPIC_API_KEY"),
    base_url="https://api.anthropic.com/v1/",
)

response = client.chat.completions.create(
    model="claude-opus-5-6",
    messages=[
        {"role": "system", "content": "You are a helpful assistant."},
        {"role": "user", "content": "Who are you?"},
    ],
)

print(response.choices[0].message.content)
```

`ANTHROPIC_API_KEY` holds a Developer API key from the Claude Console, `base_url` is the Claude API endpoint, and `model` names a Claude model. The reply text is at `response.choices[0].message.content`. A personal or service account key scoped to the organization also requires the `anthropic-workspace-id` header on every request.